**Q: Columns on the "Address details" tab of the TRES contacts export?**

There are seven: Contact Address, Network, Inflow Txs, Outflow Txs, Inflow USD, Outflow USD and Total USD. "Address details" is the enrichment tab of the XLSX workbook created by `tres-export-3rd-party-contacts`, a skill in the TRES Finance plugin for Claude Code that exports unidentified counterparty addresses. Its rows are sorted by Total USD in descending order. One of the skill's example rows lists an EVM address with 142 inflow transactions, 38 outflow transactions, 1,240,500 inflow USD, 890,200 outflow USD and a Total USD of 2,130,700.